A garden-center chain's admin app models plugin access as an on/off switch, and before saving it checks whether a rule already exists so that it can choose between "create" and "edit" code paths.

Both ideas need changing for the Plugins API in Claude Enterprise. Access to an organization-owned plugin is expressed as `installation_preference`, which takes one of four values: `required`, `auto_install`, `available` or `not_available`. One request handles both paths:

```
POST /v1/organizations/plugins/{plugin_id}/installation_settings/{target}
```

```json
{ "installation_preference": "auto_install" }
```

That field is required, and it is the only one in the body. The call creates the target's setting or changes the value it holds, then returns the setting. Sending a value that the target already holds changes nothing. `{target}` is `organization` or an `rbac_group_` ID, and the Enterprise Admin API key needs `write:plugins`.